A remote session transcript, as returned to Claude Enterprise organizations by the Compliance API endpoint `GET /v1/compliance/apps/sessions/remote/{session_id}/messages`, is not a complete record of the session. It omits thinking blocks and images, and it does not contain every message that Claude received. The role label has a limit too: a message with the `user` role is not always one that a person wrote.